Two opposite failures can follow from how a prompt is written for Claude Fable 5. With too little detail, Claude will often fall back on industry best practices for its choices and assumptions, whether or not they suit the task. With too much, it will keep to the instructions even where changing course may be better. Ignoring one's unknowns (the difference between what Claude was given and the real constraints of the work) produces both failures. This is the author's view in the July 6, 2026 article "A field guide to Claude Fable 5," which describes instruction as a delicate balance.